# Mentoring conversation: the two meanings of "stream" in Java pagination

A junior developer brought two snippets from an application that lists Claude API message batches with the Anthropic Java SDK.

**"Both mention streams. Are they the same thing?"**

They are not. The first snippet uses the synchronous client, where `.stream()` turns the auto-pager (the object that fetches further pages automatically) into an ordinary Java Stream:

```java
BatchListPage page = client.messages().batches().list();
page.autoPager().stream().limit(50).forEach(batch -> IO.println(batch));
```

`limit(50)` caps the processing at 50 batches.

**"And the second?"**

It goes through `client.async()`. The list call yields a `CompletableFuture<BatchListPageAsync>`, and `autoPager()` on that page gives an `AsyncStreamResponse`, an SDK class from `com.anthropic.core.http`. Items are consumed by subscribing to it inside `thenAccept`:

```java
CompletableFuture<BatchListPageAsync> pageFuture = client.async().messages().batches().list();

pageFuture.thenAccept(page -> page.autoPager()
    .subscribe(batch -> {
        IO.println(batch);
    })
    .onCompleteFuture()
    .whenComplete((unused, error) -> {
        if (error != null) {
            throw new RuntimeException(error);
        }
        IO.println("All batches seen");
    }));
```

**"Could I stop after `subscribe`?"**

Yes, if receiving each batch is all that the code needs. The two extra calls exist to learn the outcome. In `whenComplete`, a non-null `error` signals that pagination failed, and a null one signals that nothing is left.

**"Is that the only way to get the outcome?"**

Passing an `AsyncStreamResponse.Handler` to `subscribe` is the other way. The `onCompleteFuture()` chain suits code that is already organized around futures.